Suppose the OAuth authorization server for your MCP servers lives on your internal network, or has a source-IP allowlist that keeps Anthropic out. For OAuth sign-in through a Claude Enterprise MCP tunnel, you then add a route for that authorization server. Apart from this case, the only servers that belong among the tunnel's routes are MCP servers that require OAuth.